Follow one Claude Managed Agents environment through a sequence of actions and the webhooks line up as follows. Creating it sends `environment.created`. Changing a field sends `environment.updated`, but submitting the same values again sends nothing, because no field changed. Archiving it sends `environment.archived`, and a second archive request is silent. Deleting it afterwards still produces an event even though it was already archived, and that last type is `environment.deleted`.